Nicole Judson, Influencer Marketing Manager at Miro, gave this advice to teams new to Claude Cowork: "Start with the task you dread most, not the one that sounds most impressive." In her own case that task was content review. She described it to Anthropic as high-volume, tedious and low in creative reward, and said that was exactly where Cowork delivered. Her review work covered scripts and captions submitted by influencers for Miro's events.